Whose allowance is the 300 requests per minute for creating, or the 1,200 per minute for reading? Neither number is stated for an individual agent or session. Claude Managed Agents, a beta feature of Claude Platform, defines its create and read endpoint limits for each organization. A developer sizing a new workload should therefore compare the organization's Managed Agents traffic with those figures, and should also account for the spend limits and usage-tier rate limits that the organization carries.